Grader variance is noise contributed by the grader, the function that scores outputs in a Claude Platform eval, and it sits on top of model variance. To detect it, run the grader twice on the same output and compare. A changed result shows that it is present, and the developer should then measure it and include it in the report.